Aiko is rushing to submit her genealogy-research plugin before a conference. Her manifest has little more than a working title, and the validation report flags missing fields. She needs to know whether that stops her.

It doesn't. In the Claude plugin directory's developer portal, leaving `description`, `author`, or `version` unset in `plugin.json` produces only a warning, and she can submit without fixing it. The plugin still has to follow the Anthropic Software Directory Policy. Setting the three fields clears the warning:

```json
{
  "name": "rootfinder-genealogy",
  "description": "Organizes family history research",
  "author": { "name": "Aiko Mori" },
  "version": "1.0.0"
}
```

The working title deserves her attention first, because the plugin's name should be settled before she submits. Afterward, she should raise `version` with every release.